At a heating and cooling contractor, Claude can reorder parts through a tool. The developer turned prompt screening off to cut noise, and now purchase actions run without his server ever seeing them.

The setting he needs in Claude Enterprise's Inference hooks is **Validate tool calls**. It sends the tool calls in each of Claude's responses to the organization's AI security server and waits for the verdict before they run. It can't work alone. While **Check prompts and tool calls** is off, it shows as off and can't be changed, and while **Enforce verdicts** is off, it has no effect. He turns **Check prompts and tool calls** back on, makes sure **Validate tool calls** and **Enforce verdicts** are on, and allows about a minute for the change to reach every Anthropic server.